**Q: One of my assumptions got the top risk score and the test for it is about three years away. I take it the scientific-problem-selection workflow would send me back to rethink the project?**

It would. In the complete workflow (Skill 9) of the scientific-problem-selection skill in Anthropic's Bio-Research plugin, Phase 3 (Risk Analysis) scores every assumption on risk from 1 to 5 and on time to test. The phase ends with a checkpoint asking whether your risk profile is acceptable. The rule is that if risk-5 assumptions are more than 2 years out, you return to Skill 1, the ideation skill, to reframe the project. A risk-5 assumption three years out falls past that threshold.